Signing up online took the systems developer at a regional theater chain five minutes, so he expected the rest of his Claude test environment to be just as quick. He found no form for the second half.

Testing every Compliance API endpoint requires two linked organizations, and they come from different places. The Claude Enterprise sandbox organization is provisioned through Anthropic, so the developer contacts the company's Anthropic representative to set it up. The Claude Console organization is self-service: he creates it at `platform.claude.com`, using the same email address.

If the theater chain works with a Claude Enterprise organization that already exists, its primary owner can enable the Compliance API directly in claude.ai. Once both organizations exist, they are linked under a shared parent, and keys are created after that.